**Code review: a TypeScript webhook worker for a Managed Agents self-hosted environment**

A developer submitted a webhook-driven worker for a Claude Managed Agents self-hosted sandbox, written against the TypeScript SDK's `client.beta` interface. The handler verified deliveries correctly with `client.beta.webhooks.unwrap(body, {headers})`. It then awaited a loop that polled the work queue and serviced each claimed item with these two calls:

```typescript
client.beta.environments.work.poller({environmentId, environmentKey, blockMs: null, reclaimOlderThanMs: 2000, drain: true, autoStop: true})

client.beta.environments.work.worker({workdir}).handleItem({workId, environmentId, sessionId, environmentKey})
```

**Comment 1: the handler awaits the drain.** Session runs take longer than a webhook delivery is allowed to take. Acknowledge the delivery, run the loop as a detached promise, and make sure that the process survives until the promise settles.

**Comment 2: `autoStop` should be `false`.** That option makes the poller post a stop signal. Here the items go to `handleItem`, which performs the force-stop on its own.

**Comment 3: the secret is missing.** Every claimed `work` item must have its `secret` forwarded as `workSecret: work.secret`. The worker needs it to mount the session's memory stores, and a session that attaches a memory store fails at claim time when it is absent.

**Comment 4: remove the type check.** The submitted loop tested `work.data.type` before each call. `handleItem` passes over non-session items without help, so the test adds nothing.

The corrected calls are:

```typescript
client.beta.environments.work.poller({environmentId, environmentKey, blockMs: null, reclaimOlderThanMs: 2000, drain: true, autoStop: false})

client.beta.environments.work.worker({workdir}).handleItem({workId, environmentId, sessionId, environmentKey, workSecret: work.secret})
```